**What type of thing comes back when I add a user to an RBAC group with the Claude API? And is this a beta endpoint?**

The Add RBAC Group Member endpoint returns a `BetaRBACGroupMember` object. As the `Beta` prefix in that name suggests, the endpoint sits among the beta organization endpoints of the Claude API. You call it with `POST /v1/organizations/rbac_groups/{rbac_group_id}/members`, passing a `user_id` in the body. In Anthropic's example of a successful call, the returned JSON has `"type": "rbac_group_member"` along with the IDs of the group and the user. Only Claude Enterprise organizations have access to the RBAC Groups API that the endpoint belongs to.